A watch is the ongoing work that Claude does on a pull request after `/ship` or `/steward` in Claude Code, and failing checks are part of it. On GitHub, Claude reads GitHub Actions logs and re-runs failed jobs. On GitLab, Bitbucket, and Azure DevOps, Claude reads logs only from GitLab CI/CD, Bitbucket Pipelines, and Azure Pipelines. Re-running is narrower on those hosts, covering some GitLab jobs and Azure builds.